**Questions and answers: MCP App failures in Claude that depend on the platform**

An MCP App is an interface that an MCP connector renders within a Claude conversation. The platform on which it breaks narrows down the cause.

**My app works on desktop and web, but on iOS its images, scripts, or API data never arrive. Where do I look?**
Check whether your server, CDN, or web application firewall (WAF) gates access on the `Referer` header. WebKit on iOS doesn't send that header on cross-origin subresource requests, so such a rule rejects them.

**Does the missing `Referer` affect my MCP tool calls?**
It concerns requests the app makes directly from the user's device, such as fetching a bundle or calling your API from client-side code. Tool calls take another route: they are proxied through Claude's backend and leave from Anthropic's published IP ranges.

**On the web and in Claude Desktop I see an error where the app should be. I recently set `_meta.ui.domain`. Is that related?**
It can be. That field lets conversations share one sandbox origin, and Claude validates it against your connector URL. A failed validation on those platforms shows an error instead of the app. Confirm that the value was derived from the exact URL configured for the connector in Claude.

**My server is a local stdio process. What URL do I hash?**
There isn't one, so `ui.domain` can't be used. Remove it, or deploy the server as a remote connector.